**Labeling records that are unavailable or unverified**

Some entries in a Compliance API local session transcript (Claude Enterprise) exist in the record without being verified Claude API captures. Their content may be unavailable, supplied by the client, or generated by the endpoint. An export should keep them as present rather than report gaps. The client-supplied and endpoint-generated kinds open with explanatory text in brackets, marked `truncated: true`. The field that separates these cases is `provenance`: `null` for verified content, the common case, or an object typed `content_unavailable`, `client_asserted` or `synthetic_marker`. Parsers should tolerate other types and reasons too.